An outdated pricing helper is still listed for a furniture retailer's sales staff. The developer on call plans to delete it by script and push a corrected copy to the same collection. That collection, however, mirrors the team's GitLab repository.

Neither step is possible through the Claude Enterprise Plugins API. Plugins, the packages that extend Claude for members, live in containers called marketplaces. When a marketplace's source is `github`, `gitlab` or `public_git`, its contents are synchronized from Git. Such a marketplace accepts no uploads, and the API cannot delete its plugins, so `DELETE /v1/organizations/plugins/{plugin_id}` is not the route here. The reason is practical: the next synchronization would undo either change.

The fix belongs in the repository. The developer corrects or removes the pricing helper in GitLab and lets synchronization carry the change to the marketplace.